Beekeepers send an advice app everything from "How many legs does a bee have?" to long accounts of a failing hive. The developer doesn't want to sort messages into easy and hard by hand.

Adaptive thinking in the Messages API does that scaling. Thinking is the reasoning Claude does before answering, and the adaptive type fits the amount to the request: little or none for a one-fact question, and lengthy work for something like a tricky bug. In Python:

```python
response = client.messages.create(
    model="claude-opus-5-6",
    max_tokens=16000,
    thinking={"type": "adaptive"},
    messages=[{"role": "user", "content": prompt}],
)
```

If the app later gives Claude tools, such as a weather lookup or a hive-log search, Claude can also think after each tool result. That behavior is named interleaved thinking.